# Where Claude Code usage telemetry goes

Claude Code's usage telemetry belongs to the non-essential telemetry category of Claude Desktop on third-party (3P), the category controlled by `disableNonessentialTelemetry`. Its destination is `api.anthropic.com`. While the category is on, allow that host at your network perimeter. You don't have to add it to `allowedEgressHosts`, because Claude Code sends this telemetry from outside the agent's sandbox.